**Q: I'm using a streaming input session with the Claude Agent SDK. After an error result I tear it down and start over, since I assumed the session is dead. Necessary?**

Generally no. A streaming input session stays alive after an error result, and you can keep sending messages to it. The exception is a session crash, after which the session doesn't stay alive.

TypeScript has one more behavior to plan for. The loop over `query()` in a streaming input session throws when the last response ends in an error result. If your TypeScript code has to continue past that point, put the loop inside a try block.